An event-catering app reuses one lookup table of status names for two inputs: the live stream of an agent's work and the notifications posted to its backend. Messages from the second input keep landing in the "unknown" branch.

Some session events in Claude Managed Agents have one name on the session's event stream and another as a webhook (beta, on the Claude API and Claude Platform on AWS). The table needs both spellings.

The stream's `session.status_idle` is the webhook `session.status_idled`. It signals that the agent is awaiting input, for instance a tool permission approval or a new user message.

The stream's `session.status_running` is the webhook `session.status_run_started`. It fires at every transition of the session to `running`, so one session can produce it many times, and the app should not read it as a single start signal.